A freight company keeps its shipment records in an old desktop program that has no API and no export button. A developer there wants Claude to open the program, look up an order, and copy the delivery date into a form, the way a clerk would.

The computer use tool on Claude Platform fits this job. It gives Claude three abilities in a desktop environment: taking screenshots to see what is on screen, controlling the mouse, and controlling the keyboard. Together these let Claude work through a desktop interface autonomously. To enable it on a model such as Claude Opus 5.6 (`claude-opus-5-6`), add `{"type": "computer_toolset_20260801"}` to the `tools` array of a Messages API request. Claude then requests actions such as clicks and keystrokes, and the freight company's application carries them out in its own environment.